**Four ways to work across records in Salesforce SOQL, compared**

The Salesforce REST API reference in the salesforce plugin of Anthropic's claude-tag-plugins repository describes several constructs in SOQL, the language run by `GET /query`, that reach beyond a flat list of one object's fields.

| Construct | How it is written | Naming rule | Depth |
|---|---|---|---|
| Parent relationship | Dot path | Standard lookups drop `Id`; custom lookups swap `__c` for `__r` | Up to 5 levels |
| Child relationship | Subquery in `SELECT` | Relationship name, not object name | Up to 5 levels (1 on older API versions) |
| Semi-join or anti-join | Subquery in `WHERE` | Object name, as in `FROM Opportunity` | |
| Aggregate | Function, often with `GROUP BY` | Results aliased `expr0`, `expr1`, ... or by a given alias | |

Going upward to a parent, the lookup field `AccountId` yields the path `Account.Name`, and `Parent__c` yields `Parent__r.Name`.

Going downward to children takes a subquery:

```
SELECT Id, (SELECT Id, Email FROM Contacts) FROM Account
```

`Contacts` here is the relationship name, which is usually the plural. A custom one looks like `ChildObjects__r`. Describing the parent object shows the name in `childRelationships[].relationshipName`.

A semi-join filters on another object: `WHERE AccountId IN (SELECT AccountId FROM Opportunity WHERE ...)`. It sits among the ordinary operators, which are `=`, `!=`, `<`, `<=`, `>`, `>=`, `IN (...)`, `NOT IN (...)`, the string-only `LIKE` with its `%` wildcard, and `INCLUDES` / `EXCLUDES` for multi-picklists. `AND`, `OR`, `NOT` and parentheses join them.

Aggregation summarizes rows with `COUNT()`, `COUNT(field)`, `COUNT_DISTINCT(field)`, `SUM()`, `AVG()`, `MIN()` and `MAX()`. Once `GROUP BY` is present, the response records are of type `AggregateResult`. Subtotals come from `GROUP BY ROLLUP(...)` or `CUBE(...)`.